**`forceLoginMethod`, `forceLoginGatewayUrl` and `parentSettingsBehavior` for a Claude apps gateway**

These three keys point Claude Code at a Claude apps gateway, the self-hosted service that sits between developers' Claude Code clients and the organization's model provider. An administrator places them in the per-OS managed settings file, deployed via MDM or directly on disk:

```json
{
  "forceLoginMethod": "gateway",
  "forceLoginGatewayUrl": "https://claude-gateway.internal.example.com",
  "parentSettingsBehavior": "merge"
}
```

The first two keys make `/login` open directly on the **Cloud gateway** screen with the URL already filled in. The developer presses Enter to connect. The TLS fingerprint prompt shown on first connect still appears.